**A conversation between two engineers about a research agent**

"Our agent makes a lot of search calls, and the input token count keeps climbing," said the first engineer. "Would programmatic tool calling help?"

"Possibly. That's the Claude Platform feature where Claude writes code that calls our tools from a code execution container," said the second. "There are results for agentic search. On BrowseComp and DeepSearchQA, adding it on top of basic search tools improved performance by an average of 11 percent with 24 percent fewer input tokens. Those figures belong to those benchmarks."

"Why would tokens drop?"

"Picture checking 20 employees for budget compliance. Traditional tool use takes 20 separate model round trips and drags thousands of expense line items into context. Programmatically, a single script does all 20 lookups, filters them, and hands back just the people who went over their limits. Hundreds of kilobytes become a few lines."

"We run on Claude Platform on AWS. Is it offered there?"

"It's stable there. It's also stable on the Claude API, on Claude Models on Google Cloud (Anthropic managed), and on Microsoft Foundry (hosted on Anthropic). We'd need the code execution tool at version `code_execution_20260120` or later, plus a supported model such as claude-sonnet-5-6."

"Anything else that belongs in the write-up?"

"The retention terms. The feature is built on code execution containers, and data is retained up to 30 days. It isn't eligible for zero data retention, which is abbreviated ZDR."